An engineer hearing about Claude Code for the first time needs to learn what the tool is, how to start, what to try, and how code is handled. A single rollout message can cover all four: a description of the agent, setup steps that take two minutes, one specific task, and a data-handling answer offered up front. In the Claude Code communications kit, the message built this way is the standard org-wide announcement, as distinct from the executive-sponsor and pilot variants.